**Amazon Bedrock guardrails and gateway stream events in Claude Code**

An Amazon Bedrock guardrail can block a reply, and when it does, the stream events Bedrock sends can reference a content block whose `content_block_stop` event already arrived. Claude Code relies on receiving those events as Bedrock sent them. An LLM gateway sitting between Claude Code and Bedrock therefore needs to pass them through unchanged, even though they point at a content block that has already been closed.